Narrowing a Jira Cloud issue search starts with picking a field. For placement there are `project`, `issuetype`, `component`, `labels`, `sprint`, `epic` (or `"Epic Link"`), `parent`, `fixVersion` and `affectedVersion`. State is covered by `status`, `statusCategory`, `priority` and `resolution`; people by `assignee`, `reporter`, `creator`, `watchers` and `votes`. Wording is searched through `summary`, `description`, `comment` or full-text `text`, dates through `created`, `updated`, `resolved`, `due` and `lastViewed`, and identity through `key` and `id`. These are the JQL clauses named by the jira-api skill in Anthropic's `claude-tag-plugins` repository, JQL being Jira's search query syntax.

```
project = PROJ AND text ~ "PROJ-1"
```